Claude 3.7 Sonnet, used with Cursor, improved developer productivity at Vanta, according to the company's Claude case study. This was separate from Vanta's core compliance remediation feature. Iccha Sethi, VP of Engineering, said the team had previously tried alternatives and remained skeptical of code generation tools, and that the high-quality code from Claude 3.7 Sonnet built trust in AI coding tools among Vanta's engineers.